The funding-digest skill, part of the partner-built S&P Global plugin in the anthropics/financial-services repository, has a rule titled "Batch carefully and validate." It applies when the company universe, meaning the list of companies a digest covers, reaches 50 or more names. Claude is told to process such a list in groups of 15–20. When a batch finishes, Claude checks which companies returned empty results and runs them through the fallback steps, such as retrying with the legal entity name or the `company_id`, before starting the next batch.